At a real estate agency, Hannah builds internal tools. Her booking form sets up video viewings for clients, and the sales manager wants a dashboard showing which viewings have begun and which are over.

The pattern she needs is the REST API → Webhooks skill chain from the webhooks subscriptions reference in the Zoom plugin (partner-built/zoom-plugin in Anthropic's knowledge-work-plugins repository). A skill chain combines REST API calls with event-driven workflows. In this one, the app creates a meeting and subscribes to events, and the stated use case is tracking the meeting lifecycle. Webhooks are the real-time notifications that Zoom sends to her endpoint, so the dashboard can update as they arrive. Relevant meeting events include `meeting.started`, triggered when a meeting begins, `meeting.participant_joined`, triggered when a participant joins, and `meeting.ended`, triggered when the meeting ends. Hannah creates each viewing through the REST API and listens for those events.